At a semiconductor fab, a script backs up each Slack channel's Claude settings, swaps one shared setup for another, and then restores the backup. It also fails with `400` on a single channel, the one that the incident rotation uses.

Both points are covered by the attachment rules of the Claude Tag API, a beta API that only Claude Enterprise organizations can use. The shared setups are Bundles. Attaching or detaching a Bundle leaves the Slack channel's or workspace's settings unchanged, so the backup and restore steps around the swap aren't needed.

The error has a defined cause. Attach and detach requests both return `400` for a channel or workspace that an on-call setup manages, and both return `400` for the on-call Bundle itself. The script should leave those channels, and that Bundle, out of its swap list.